# How to Collect the Zoom Scopes for a Meeting with Registration

These steps draw on the granular OAuth scopes reference in the Zoom plugin, a partner-built Claude plugin in Anthropic's knowledge-work-plugins repository. That reference lists the scope strings for each Zoom API endpoint. Unless a step says otherwise, every scope below is also listed with an `:admin` suffix and with a `:master` suffix.

1. **Cover the meeting itself.** Use `meeting:write:meeting` to create it, `meeting:read:meeting` to get it, `meeting:update:meeting` to update it and `meeting:delete:meeting` to delete it. Add `meeting:read:list_meetings` if the app lists meetings and `meeting:update:status` if it updates meeting status.

2. **Handle the registration questions.** Updating them takes `meeting:update:registration_question`. Listing them takes `meeting:read:list_registration_questions`, which is the exception in this guide: it has an `:admin` variant but no `:master` variant.

3. **Invite people.** Getting the meeting invitation uses `meeting:read:invitation`, and creating the meeting's invite links uses `meeting:write:invite_links`.

4. **Register attendees.** One registrant is added with `meeting:write:registrant`. Batch registration has a separate scope, `meeting:write:batch_registrants`.

5. **Maintain the registrant list.** Get a single registrant with `meeting:read:registrant`, list registrants with `meeting:read:list_registrants`, update a registrant's status with `meeting:update:registrant_status`, and delete a registrant with `meeting:delete:registrant`.

An app that only creates a meeting, generates invite links and adds registrants one at a time would draw on these entries, shown in their `:admin` form:

```
meeting:write:meeting:admin
meeting:write:invite_links:admin
meeting:write:registrant:admin
```